The zero data retention (ZDR) status of fine-grained tool streaming is Eligible, with one qualification: restrictions apply to Covered Models. Fine-grained tool streaming is the Messages API feature that sends a tool's input to the client as Claude generates it, unbuffered and unvalidated. Model availability and ZDR are separate questions here. The feature can be used on every Claude model, while its ZDR eligibility is subject to the restrictions for Covered Models.